**`compartment_id` in the Get Workspace response**

`compartment_id` is a field returned by the Get Workspace endpoint on Claude Platform. It holds the workspace's compartment ID, the identifier that an AWS KMS key policy lists when a customer-managed encryption key (CMEK) is limited to specific workspaces. The Claude Console displays the same value as **Compartment ID** under **Encryption key** on the Data retention page.